**Q: A colleague says Anthropic's differentiation skill won't give my below-level readers drills while everyone else gets the interesting prompt. True?**

Your colleague has the rule right. Rule R2 in the English language arts (ELA) reference of the `k12-lesson-differentiation` skill states that engagement must be preserved at the Below tier, the version for students below proficiency level. It tells Claude not to assign richer texts or prompts to the At and Above tiers while handing drill-like work to Below. All tiers work with the same text and the same essential question. What differs is expressed in the reference's own phrase: "different supports, not different tasks."